**Q: Honestly, why bother with subagents in the Claude Agent SDK? Couldn't I just write one long system prompt that covers every domain?**

Subagents, which the main agent invokes through the Agent tool, give you three benefits:

1. **Specialization.** Each subagent is an expert in its own domain and has its own instructions.
2. **Separate context.** Every subagent has its own conversation history and its own tools, apart from those of the main agent.
3. **Parallelization.** Multiple subagents can work simultaneously on different aspects of a task.

The Claude Cookbook's chief of staff example, written with the Python SDK, shows the first two. Asked whether to hire five engineers, the main agent delegates to a `financial-analyst` subagent, which makes its own Bash and Read calls in a separate context and returns its results to the main agent.